# Self-test: will this retry use the credit?

Background: with the fallback credit beta on the Messages API (header `fallback-credit-2026-07-01`), a refusal can include `fallback_credit_token`. Sending it on a retry to another model lowers the cost of caching the conversation again. Judge each case before reading the answer.

**1. A nightly job submits prompts through batch processing and plans to retry the refused ones with their tokens.**
There are no tokens to use. Batch processing doesn't return them, and it doesn't redeem them either.

**2. A developer adds `fallbacks` to a retry that already carries the token, hoping for a third attempt.**
The two conflict. A retry sending the token can't set `fallbacks`.

**3. A chat app turns on `resumption` for Resumable Messages and reads the token from a refusal.**
It reads `null`, and `fallback_has_prefill_claim` is `null` as well. Requests with `resumption` on can't send the token. The resumption token provides the same credit when retrying on another model.

**4. Server tools ran before the refusal, `fallback_has_prefill_claim` is `true`, and the retry drops the partial answer.**
The token doesn't work here. In this situation it works only if the retry continues the response, which means appending the refused `content` as a final assistant message. A retry that starts over can run those tools a second time and bill them again.

**5. The app prefers a normal-price answer to an error when the token is rejected.**
Replace the string with `{"token": token, "mode": "best_effort"}`. That avoids the 400 error and serves the retry at the normal price.